**Changing tools partway through a conversation**

Altering the tools in the middle of a Claude conversation is a beta capability called mid-conversation tool changes, and turn-scoped system messages share that status. Their parent feature, mid-conversation system messages, isn't marked beta. An application that needs no beta features can still force tool use, use parallel or programmatic tool calling, request structured outputs with strict tool use, and stream messages with fine-grained tool streaming. All of these are Messages API features of Claude Models on Google Cloud (Anthropic managed), the Claude API accessed via a Google Cloud project.